Every morning, Tobias copies fresh temporary keys out of his company's AWS portal and pastes them into his terminal before starting Claude Code on Amazon Bedrock. He already has a single sign-on profile on his laptop and suspects the copying is unnecessary.

He can point Claude Code at that AWS SSO profile in two steps: sign in, then set `AWS_PROFILE`. In Bash or Zsh:

```bash
aws sso login --profile=your-profile-name

export AWS_PROFILE=your-profile-name
```

On his Windows machine, in PowerShell:

```powershell
aws sso login --profile=your-profile-name

$env:AWS_PROFILE = "your-profile-name"
```

In both places he replaces `your-profile-name` with the real name of his profile. The sign-in goes through IAM Identity Center in the browser and produces temporary credentials. A colleague without a profile would first create one with `aws configure sso`.